A legal team that wants to see how contract clauses measure up against its own positions can have each clause labelled as standard, fallback, deviation, or missing. Next to the team's position sits the quoted wording from the contract, and whatever requires sign-off is routed to the appropriate approver. The inputs are the team's playbook and the contracts under review. Anthropic presents this on its Claude for legal teams page under the heading "Check contracts against your playbook", as one of Claude's legal artifacts, which are editable, ready-to-use templates.